Two engineers setting up an unattended billing worker disagree about how it should prove who it is to get into a Model Context Protocol (MCP) server. One wants a password-like string because it is quick to set up. The other wants the worker to sign something with a key.

The MCP OAuth Client Credentials extension, which lets programs authenticate without a user, supports both formats. Client secrets, a `client_id` paired with a `client_secret`, are meant for simpler deployments. JWT Bearer Assertions, where the client signs a JSON Web Token with its private key, are the recommended format. Assertions are preferred when possible for two reasons: they are short-lived, and the signing key never has to be transmitted. A client secret, by contrast, is long-lived and is sent to the authorization server's token endpoint.